**Telling Claude that a wait lasts at most an hour**

A one-hour ceiling on each wait is written as the integer `3600`, which falls inside the permitted range of `1` to `86400` seconds. The Claude API passes the number to Claude, and enforcing it is left to the application. It goes in the optional `max_wait_seconds` field:

```json
{ "type": "wait_20261101", "name": "wait", "max_wait_seconds": 3600 }
```

This is the entry for the wait tool used with async tools. Its `type` and `name` never vary, and like any tool in `tools` it may also carry `cache_control`.